**What a Claude customer support agent is, and when to build one**

A customer support agent on Claude Platform is a chatbot built on the Claude API that answers product questions, stays on topic, and produces quotes through tool use, meaning that Claude requests a call to an external API and uses the result in its reply. Anthropic's guide to building such an agent uses car insurance as its running example.

Several operational pressures signal that part of a support process is worth automating with a large language model (LLM) such as Claude.

The first is repetition. When a support queue holds a high volume of similar questions, Claude can work through them efficiently, which leaves human agents free for the more complex issues.

Coverage and capacity are the next signals. A business that must answer customers 24/7 faces the cost and difficulty of staffing people continuously, whereas Claude provides support at any hour without fatigue. A business with peak periods can let Claude absorb a sudden rise in queries, with no need to hire and train additional staff.

Consistency of voice is another. Human agents might differ in how they communicate. Claude can be instructed to represent a brand's tone and values consistently across conversations.

An insurer whose chat queue is full of near-identical coverage questions, whose customers write in overnight, whose volume spikes at certain times, and whose marketing team wants a single recognizable tone shows four of these indicators at once, and it is a natural candidate for a Claude support agent.